Transposing sheet-music files for a community orchestra involves nothing online, so the developer wants an agent with the standard built-in tools and no browsing.

A single toolset entry expresses this in Claude Managed Agents. `default_config` applies the `auto` permission policy, and `configs` switches off the two web tools by name. With the Python SDK:

```python
agent = client.beta.agents.create(
    name="Score Helper",
    model="claude-opus-5-6",
    tools=[{
        "type": "agent_toolset_20260401",
        "default_config": {"permission_policy": {"type": "auto"}},
        "configs": [
            {"name": "web_fetch", "enabled": False},
            {"name": "web_search", "enabled": False},
        ],
    }],
)
```

`web_fetch` and `web_search` should be enabled only when the job as described needs the web. Under `auto`, a call can pause for approval, and the application answers with a `user.tool_confirmation` event. When nobody is watching the run, the answer is `deny`; replying `allow` to every paused call is never the right handling.